# How to keep a copy of your Claude monthly recaps before deleting them

The monthly recap in the Claude apps describes the topics you brought to Claude and when you tend to use it. It is available on Free, Pro, Max, and Ultra plans (not Team or Enterprise), and you view it on the Reflect page in Settings. If you want to clear your stored recaps but keep a copy, the order of the steps matters, because a data export leaves out recaps that you have already deleted.

1. **Export first.** Open Claude on the web or in Claude Desktop and export your data there.
2. **Look for older periods in the export.** Saved recaps from earlier months are included, even though the Reflect page doesn't show them.
3. **Write down your break reminders and quiet hours if you want a record of them.** These settings live in **Settings > Wellbeing** (or **Settings > Time and focus** in the older Settings layout), and data exports don't contain them.
4. **Open your recap.** On the web or Claude Desktop, go to **Settings > Wellbeing** and select "View" under **Reflect** (or go to **Settings > Reflect** in the older layout).
5. **Delete.** Select "Delete stored reflections," the last thing on the page, then select "Delete."

Step 5 covers all periods on all your devices for the account you're using, and it can't be undone. In some cases, a recap can stay stored for longer. Your chats aren't deleted, and with memory on, a new recap may be generated the next time you open the page.